**Sending events to a Bedrock session and listing them in Go**

Events go into a session and are listed from it through a single path, /v1/sessions/{session_id}/events, in the beta Bedrock namespace of anthropic-sdk-go. With POST, the program delivers events and receives `*anthropic.BetaManagedAgentsSendBedrockSessionEvents`. With GET, it receives a `*pagination.PageCursor` of `anthropic.BetaManagedAgentsBedrockSessionEventUnion`. The Go names are `Send` and `List` on `client.Beta.Bedrock.Sessions.Events`.

```go
var sendParams anthropic.BetaBedrockSessionEventSendParams
sent, err := client.Beta.Bedrock.Sessions.Events.Send(ctx, sessionID, sendParams)

var listParams anthropic.BetaBedrockSessionEventListParams
events, err := client.Beta.Bedrock.Sessions.Events.List(ctx, sessionID, listParams)
```